"Strong performance this quarter" is all a draft note says about why revenue rose, and the senior analyst reviewing it wants concrete grounds for sending it back. The content checks in the quality checklist of the earnings-analysis skill, in Anthropic's anthropics/financial-services repository, give her those grounds: key drivers must be explained, "not just 'strong performance'" in the checklist's terms. The same group has six more checks. The beat or miss is clearly stated and quantified. Updated estimates are provided with old vs. new shown. The price target is updated or explicitly maintained. The rating is confirmed or changed with rationale. Guidance is analyzed, if the company provided it. Thesis impact is assessed. A draft that leaves the price target unmentioned also fails, because keeping it unchanged has to be stated explicitly.